**Q: Our script is the only thing that writes to our Claude Tag Bundle, and read-only mode is on. Can I just push my saved plugin list without reading first?**

No, read first and merge. Update Bundle Plugins in the Claude Tag API (beta, Claude Enterprise only) removes every plugin you leave out, and removed plugins can't always be added back.

Your script may not be the only writer. A person can edit the list in claude.ai, and read-only mode doesn't prevent that. A person can also connect a credential, and for some services claude.ai then adds Anthropic's plugin for that service. Call Get Bundle Plugins, merge in the plugins added since your last request, and send the combined `plugin_ids`.